**Q: I'm picking between a few software tools and also keeping an eye on young companies. Am I right that the Product Hunt plugin for Claude can help with both?**

Yes, going by its Claude marketplace listing. The listing presents the Product Hunt plugin as a way to discover and research software, drawing on over ten years of launch history. For choosing between tools, it says you can compare them using community ratings and reviews. For tracking companies, it says you can shortlist recent startups for investment research. It also mentions browsing past leaderboards. All of this is the listing's own account of what the plugin supports.